**Writing the manifest for a mandatory review assistant**

Tobias, a platform engineer, built an internal code review assistant, and his manager wants everyone in the company to have it. The Windows machines run Claude Desktop on 3P and can't reach a git server or an HTTPS file host, so the plugin goes in `C:\Program Files\Claude\org-plugins\`, the system-wide organization plugins directory. He needs to know what the manifest should say.

Inside the `code-reviewer` folder, the file `.claude-plugin/plugin.json` looks like this:

```json
{
  "name": "code-reviewer",
  "version": "1.0.0",
  "description": "Internal code review assistant",
  "installationPreference": "required"
}
```

The last line makes it mandatory: the plugin installs automatically, **Uninstall** is hidden, and a removed copy reinstalls at the next sync (launch or session start). One limit matters for Tobias: directory plugins work in the Claude tab, but Code sessions don't load their skills, commands, sub-agents, or hooks. Reaching Code sessions takes a plugin marketplace.